**Keeping payments and auth flows out of the MCP client**

Taking a payment, running an auth flow, or performing another sensitive or secure operation calls for a path that bypasses the client entirely. A Model Context Protocol (MCP) server handles such cases by pointing the user to an external URL, where the interaction takes place out of band. Version 2026-07-28 of the MCP specification calls this URL mode elicitation, a feature whose implementation later revisions may alter.